# Writing `run_turn` for a Managed Agents session with async tools

This procedure builds the outer loop of a Python client for a Claude Managed Agents session created with `async_tools={"type": "enabled"}`. It relies on three pieces of your own: `seen`, a set of handled event IDs; `note_result(event)`, which records calls that have a result; and `handle(event)`, which skips IDs in `seen`, answers tool calls and returns `True` when the turn ends.

1. **Neutralize old idles.** List earlier `session.status_idle` events and mark them as seen before sending the message. Otherwise a previous turn's idle, replayed from history, would end this turn.
2. **Open the stream before listing history.** The stream carries only new events. Keep history events that have `processed_at`.
3. **Note all results first,** then handle history and stream as one sequence.
4. **Reconnect.** Wait 1 second after a failed or ended stream. Re-raise an API error only for status 400, 401, 403 or 404.

```python
def run_turn(text: str) -> None:
    message = {"type": "user.message", "content": [{"type": "text", "text": text}]}
    for event in client.beta.sessions.events.list(session.id, types=["session.status_idle"]):
        seen.add(event.id)
    client.beta.sessions.events.send(session.id, events=[message])
    while True:
        try:
            with client.beta.sessions.events.stream(session.id) as stream:
                history = [e for e in client.beta.sessions.events.list(session.id) if e.processed_at]
                for event in history:
                    note_result(event)
                if any(handle(event) for event in itertools.chain(history, stream)):
                    return
        except anthropic.APIError as error:
            if getattr(error, "status_code", None) in (400, 401, 403, 404):
                raise
        time.sleep(1)
```

Use this function for one turn at a time, and only on a session that the same process created. After a reconnect, the replay can start a call whose subagent thread has already terminated. Track `session.thread_status_terminated` events to drop such calls.